Helen leads infrastructure for two product teams that run Claude Code cloud sessions on their own hosts. One team keeps a steady number of machines, and the other launches them only when work arrives. She has the basic alerts loaded and also wants word when machines vanish, sessions sit waiting, or the launcher is down.

Claude Code self-hosted environments (public beta, Team and Enterprise plans) cover this with extra Prometheus rules that load beside the sample alert rules. The choice depends on how runners, the processes that execute sessions, are provisioned:

* **Fixed fleet**: `ClaudeRunnersBelowFloor`
* **On-demand runners**, which the orchestrator starts as sessions queue: `ClaudeOrchestratorSessionsWaiting`, `ClaudeOrchestratorQueueWaitHigh`, and `ClaudeOrchestratorAbsent`

Helen gives the first team the single fixed-fleet rule and the second team the three orchestrator rules. `ClaudeRunnersBelowFloor` stays off the on-demand fleet, where it would fire whenever demand is low.